**Q: We have dozens of MCP servers with all sorts of names. How can I audit them ahead of a move to Claude Sonnet 5.6?**

Sort them into two groups. Short names built only from ASCII letters, digits, hyphens, and underscores, like `example-mcp`, are fine as they stand.

For the rest, run a test: send Claude Sonnet 5.6 a request through the MCP connector that lists those servers. It rejects a server name with a 400 error if the name is empty, runs too long, or includes an unsupported character. A host-and-port name such as `localhost:8080` fails because of its colon. The error message spells out the limits, so read it to find out what a replacement name must satisfy.